# Troubleshooting: my prompts were written for a different AI model, and I am switching to Claude

**Situation.** You have been using another large language model (LLM) to power your product. You are now changing over to Claude, Anthropic's model, and your existing prompts (the instructions your product sends to the model) were composed for the LLM you are leaving.

**What to use.** Use the prompt improver, a feature of the Claude Console. Adapting prompts that began life on other AI models is something the prompt improver can do automatically.

## Common questions

**Where do I find the prompt improver?**
The Claude Console is the place to look. The prompt improver is part of it.

**Do I need to throw away my old prompts and start from nothing?**
Prompts originally written for another AI model are what the prompt improver can adapt, so your existing prompts can serve as the starting material.

**Is adapting the prompts a manual job?**
It does not have to be, because the prompt improver performs the adaptation automatically.

**A colleague asked how we should alter our prompts for the migration. What is the short reply?**
Tell them that Anthropic offers a prompt improver in the Claude Console, and that a developer moving a product from another LLM to Claude can use it to have prompts written for the earlier model adapted automatically.